**Q: I supervise a clinic and want to know what an incoming student would actually get. What does a handoff memo from the legal-clinic plugin cover?**

A handoff memo in the legal-clinic plugin of Anthropic's claude-for-legal repository passes one active case to the next semester's student. It contains eight things:

- A case summary with the facts, practice area and current posture.
- The outgoing student's name and, if relevant, the relationship built with the client.
- Pending deadlines.
- Open issues or decisions still pending.
- The communications history.
- Pointers to case files for documents drafted or filed to date.
- What the incoming student needs to know or do first.
- The professor's flags for the incoming student, if there are any.